**Q: My team runs everything on Google Cloud. Is there any structured training for using Anthropic's models there, or do I have to piece it together myself?**

There is a course for exactly this. Claude Academy offers "Claude on Google Cloud", which is about working with Anthropic models through Google Cloud's Agent Platform. It begins with setup and then moves through prompting, tool use (connecting Claude to external functions and APIs), retrieval augmented generation (RAG), agents and production deployment patterns. Because it spans initial configuration through deployment patterns, it suits a team that wants one path from the first request to a production application. Expect to need Python proficiency and a Google Cloud account with Agent Platform access, among other prerequisites.